`sandbox.filesystem.allowWrite`, the Claude Code setting that opens more folders to writes from sandboxed Bash commands, has an ordering requirement on Linux and WSL2. Create each folder before adding it to the list in `~/.claude/settings.json`. If you skip that step, writes to the folder fail with `Read-only file system`. For the example below, both `~/.cache/my-tool` and `/tmp/build` must be created first.

```json
{"sandbox": {"filesystem": {"allowWrite": ["~/.cache/my-tool", "/tmp/build"]}}}
```

Keep such folders off your `$PATH`, since a program written there could later run outside the sandbox.